**MCP transport layer**

The transport layer is the outer of the two layers of the Model Context Protocol (MCP), wrapping the inner data layer. It manages the communication channels and the authentication between MCP clients and MCP servers. Its jobs include establishing connections, framing messages, and keeping communication between participants secure. Because the transport layer hides these communication details from the protocol layer, MCP messages keep the same JSON-RPC 2.0 format on every transport mechanism.